`references/social_studies.md` is a file of the `k12-lesson-plan-creation` skill in Anthropic's GitHub repository anthropics/k12-teacher-skills, which holds the agent skills included with Claude for Teachers. The skill loads this file when the subject is social studies or history. It directs Claude to follow the inquiry arc of the C3 Framework, an inquiry design framework, to generate a single lesson positioned within a unit arc, and to point to primary sources rather than reproduce them.